A Sentry organization that enforces SSO, or has a similar policy, can reject the user-bound MCP OAuth token used by the Sentry triage quickstart for Claude Managed Agents. The quickstart's CLAUDE.md notes that no single organization is special here. The rejection shows up in one of three ways: setup reports the credential's validation as `invalid`, tool results contain 403s, or the first run fails with `mcp_authentication_failed_error`.